Late in the evening, a computer science student called Amara is setting up her laptop for a course project. She has read that a Claude Code add-on for her language depends on a separate helper program, and she can't work out where that program is downloaded.

There is no separate download to hunt for. The swift-lsp plugin for Claude Code, published in Anthropic's `anthropics/claude-plugins-official` repository, uses SourceKit-LSP, the Swift language server that provides code intelligence for Swift projects. SourceKit-LSP is included with the Swift toolchain, so installing Swift is how she gets it. On macOS that means Xcode from the App Store or `brew install swift`; on Linux it means the download from swift.org.

After installation, the command `sourcekit-lsp` should be available in her PATH, the list of folders that the shell searches for commands.